**Why is `role_ids` null on a Claude Enterprise group?**

*My sync job reads groups from the Admin API and treats `role_ids: null` the same as an empty list. Seems harmless. Any reason not to?*

There is one: the two values mean different things. `role_ids` lists the IDs of the custom roles attached to a Claude Enterprise group. A group with no roles shows `[]`. A `null` tells you that role data was temporarily unavailable during that read, so the group may well have roles that you didn't receive.

Collapsing `null` into an empty list could make your job record a group as having no roles when it does. Retry the request, for example `GET /v1/organizations/rbac_groups/{rbac_group_id}`, to distinguish a degraded read from a group that really has nothing attached.